**Commits that show up with no branch name**

Farah keeps a changelog bot for an open-source library, built on the TypeScript Agent SDK. After each commit the agent makes, her code runs an extra git command to learn which branch received it. She would like to drop that step, but a trial run produced a few entries reading "undefined".

The `Bash` tool's `BashOutput` supplies the name at `gitOperation.commit.branch`. Claude Code sets it to the branch named in git's commit summary line. It omits the field for a commit made on a detached HEAD, the state in which git has a commit checked out rather than a branch. The field also requires Agent SDK v0.3.227 or later. Since either condition can leave the value missing, Farah confirms her SDK version and adds a fallback label.

```typescript
import type { BashOutput } from "@anthropic-ai/claude-agent-sdk/sdk-tools";

function describeCommit(out: BashOutput) {
  const c = out.gitOperation?.commit;
  return c && `${c.sha} on ${c.branch ?? "(no branch)"}`;
}
```